Linked platforms is the customer's page for ending a link to your app under Linked billing (Claude Platform OAuth, beta). It's at https://platform.claude.com/keys/linked-platforms, and the customer can unlink there at any time. Anthropic doesn't tell you when this happens. Your product has to find out on its own by checking whether the customer is still linked, which your back end does with `GET /v1/user_profiles/{id}`.